Claude's monthly recap treats content from connected services, such as Gmail or Google Drive, in two ways. When Claude pulls an email or file from one of these services into a chat, the recap does not incorporate the raw email or file. It may, however, incorporate anything Claude wrote in the chat about that content. If a user asks Claude in a chat to summarize their inbox, the emails are not pulled into the recap, but Claude's summary is. The recap is available on Free, Pro, Max, and Ultra plans with memory on.